A developer building a documentation accuracy checker has helper agents write findings and other agents challenge them. The app discards every challenged finding, so the lead agent never sees what was disputed or why.

The orchestration-mode example for the Claude API (Python SDK, `claude-opus-5-6`) returns both sides. Its Workflow tool, defined by the application, runs subagents and then verifiers that attempt to refute each result. The tool result pairs each output with its verdict under numbered labels, `[agent N: task]` and `[verify N]`:

```python
joined = "\n\n".join(
    f"""[agent {index + 1}: {task}]
{result}

[verify {index + 1}]
{verdict}"""
    for index, (task, result, verdict) in enumerate(
        zip(subtasks, results, verdicts)
    )
)
```

Numbering starts at 1, and the agent label repeats the subtask text. The orchestrating model, meaning the main loop's Claude, receives each result beside its verification and can weigh the two together.